**Q: Can someone walk me through what happens, start to finish, when a user picks one of an MCP server's prompts in a client?**

A prompt in MCP (Model Context Protocol) is a set of user and assistant messages defined by the server, and using one in a client follows four steps:

1. The user selects a prompt, such as "format".
2. The system asks for the required arguments, such as which document to format.
3. The prompt is sent to Claude with those values interpolated into it.
4. Claude can then use tools to fetch additional data and complete the task.

The arguments are collected before anything reaches Claude, so the conversation it receives already names the chosen document. Any further data the task needs can be fetched by Claude with tools in the last step.